The QA checklist at a language-learning company has a line that reads "send a few sample prompts to the new customer workspace." No customer has signed up yet, and the tester wants to tick the box today.

That line has a prerequisite on Claude Platform. A company that offers Enterprise Frontier Safeguards (EFS) to its customers sends test requests only after Anthropic approves its first user profile. A finished workspace alone isn't the signal to begin.

Approval can come by either of two routes. The company can onboard its first customer, or it can use one user profile for its whole application. For the second route, the Claude Console can request approval of the whole-application profile, so the workspace is created in the Console and not with the Admin API. The tester reorders the checklist so that the approved user profile comes first and the sample prompts follow it.